A new contributor has an hour to understand an unfamiliar agent codebase and wants to know which two files to read before anything else.

For anthropics/riv2025-long-horizon-coding-agent-demo, the archived re:Invent 2025 agent that builds web apps from GitHub issues, both files sit at the repository root. `bedrock_entrypoint.py` is the entry point and the orchestrator. At container start it fetches the GitHub token from Secrets Manager, clones the harness repo, sets up SSH and installs the post-commit git hook. The work then moves to `claude_code.py`, the 2000-line agent session manager that runs the agent loop. Inside that loop the Claude SDK talks to Bedrock and code is written to disk. The file loads `BUILD_PLAN.md` and the system prompts, sends the initial message to Claude and processes tool calls asynchronously.